**Quick spec check on Claude Opus 5.5 for a design doc**

*Input types, output type, window size, how fresh its knowledge is. Go.*

Claude Opus 5.5 (`claude-opus-5-5` on the Claude API) takes text and images as input and produces text as output. Its context window holds 1M tokens.

Freshness has two entries that share one value. The training data cutoff is June 2026. The reliable knowledge cutoff, meaning the date through which the model's knowledge is most extensive and reliable, is also June 2026. Don't confuse either with the release date of September 22, 2026, which falls about three months later. If your design depends on events after June 2026, supply that information in the prompt.